Where the work lands separates several Claude Code integrations. If an incoming event should show up in the session already running on your own machine, you need channels, the research preview feature in which an MCP server pushes events into an open local session. If the work should start from a clean environment in the cloud, the matching features are cloud sessions, which use a fresh sandbox cloned from GitHub, and Claude Tag, which spawns a cloud session from an `@Claude` mention.